**My company already has access to a restricted beta. Does it apply on Google Cloud too?**

*Our existing Anthropic organization was selected for a beta feature. We've now set up Claude Models on Google Cloud (Anthropic managed), and I assumed the access follows the company.*

The access has to exist on the new organization itself. Account setup for Claude Models on Google Cloud (Anthropic managed) creates a new Anthropic organization for your Google Cloud project. It is separate from any Anthropic organization your company already has, including a Claude Enterprise organization.

Some beta features are open only to selected organizations. To use one of them through your Google Cloud project, the organization that setup created needs its own access, even though your older organization was already selected.